**Our "Code Reviewer" agent in Claude Managed Agents works well. Now we want something that writes onboarding guides. Can we just swap its prompt and tools?**

Create a new agent for that with `POST /v1/agents`. Writing onboarding guides is a different purpose from reviewing code, and a different persona or purpose calls for a separate agent.

Updating with `POST /v1/agents/{id}` is for cases where the agent is conceptually the same and only its behavior is tweaked. A sharper review prompt or an extra tool for Code Reviewer would both be updates, each adding a version to its history.

The `name` gives you a quick test: if you would give the result the same `name`, update. You wouldn't call a guide writer "Code Reviewer", so it gets its own agent.